**When I rotate my organization webhook's signing secret, how long is the overlap where the old one still verifies?**

There is no overlap. In the Claude API's organization webhooks beta, you replace the secret used to sign deliveries with:

```
POST /v1/organizations/webhooks/{webhook_endpoint_id}/regenerate_signing_secret
```

The previous secret stops working immediately. Everything delivered after that point is signed with the new one, and that includes retries of events that were first attempted before the replacement. Update your receiver right away so that its signature checks use the new value. The response to this request contains the new `signing_secret`; store it securely, because only the create and replace responses include it.